**Q: The Figma connector for Claude only works with regular Figma Design files, right? My prototypes live in Make.**

That's mistaken. The Figma MCP server, which is the Figma connector in the Claude marketplace, can retrieve code resources from two kinds of files: Figma Design files and Figma Make files. Your Make work is therefore a supported place to pull code resources from, alongside anything built in Design. The connector's marketplace listing names both file types in the same sentence and frames this retrieval as a way to "turn your ideas into production apps." That phrase is the listing's own claim about what the server is for.